Some organizations have no retention work to do before switching to `claude-opus-5-6`. Although Claude Opus 5.6 demands 30 days of data retention from most callers, a team whose organization is on standard data retention leaves its setup as it is. Running the model with zero data retention (ZDR) is also possible. Legacy ZDR allows it only for some organizations, while the ZDR arrangement under which Claude Opus 5.6 can be used as is goes by the name Enterprise Frontier Safeguards ZDR.